# How Claude Tag gets access and how its work is billed

Claude Tag is @Claude living in a team's Slack channels. It is available on Claude Team and Enterprise plans. Anthropic's On-Call Kit (the GitHub repository anthropics/oncall-kit), a reference implementation for putting Claude in an incident channel, depends on it and describes its access model in TAG-SETUP.md.

**Identity.** Claude Tag begins with no access to anything. An Owner of the Claude organization provisions an identity for it, and that identity holds its own service-account credentials. The set of credentials is called an "access bundle". The Owner scopes the bundle either to the Slack workspace or to specific channels.

**Scope.** What Claude can reach is decided by the channel in which the conversation happens. The kit states the rule as "Access follows the channel, not the person." One consequence is diagnostic: when an attempt to reach a tool fails in a thread, the probable cause is that the thread sits in a channel outside the bundle's scope.

The rule also covers routines. The On-Call Kit has an optional weather routine that posts to a channel and keeps its report page on a Slack canvas. Both the channel and the canvas must fall inside the bundle's scope.

**Billing.** Work that Claude Tag does in a channel is charged to an organization usage balance, and that balance has a spend limit. It is not charged to the seat of the person who typed the request.